**Symptom: the request succeeded, but no Word document exists on your machine**

*Setting.* A Python SDK application calls the Claude Messages API with an Agent Skill such as `docx`. Agent Skills are folders of instructions, scripts and resources that run through the code execution tool. The call returns normally, the application prints the text blocks, and nothing is saved.

*Cause.* Skills that create Excel, PowerPoint, PDF or Word documents return `file_id` attributes, and fetching the content through the Files API is the developer's job. Of the four steps involved, only the first two have happened: the Skill created the file during code execution, and the response reported its `file_id`. Downloading with the Files API, then saving or processing, are still missing.

*Check 1: are you reading the right blocks?* The IDs are inside code-execution tool result blocks, so code that reads only text blocks never sees them.

```python
def extract_file_ids(response):
    file_ids = []
    for item in response.content:
        if item.type == "bash_code_execution_tool_result":
            content_item = item.content
            if content_item.type == "bash_code_execution_result":
                for file in content_item.content:
                    file_ids.append(file.file_id)
    return file_ids
```

Two type names look alike. The outer block is `bash_code_execution_tool_result`, and its content is `bash_code_execution_result`. The innermost entries are `bash_code_execution_output` blocks, each with a `file_id`.

*Check 2: are you downloading and writing?* An ID in a variable puts nothing on disk. Each one needs these calls:

```python
for file_id in extract_file_ids(response):
    file_metadata = client.files.retrieve_metadata(file_id=file_id)
    file_content = client.files.download(file_id=file_id)
    file_content.write_to_file(file_metadata.filename)
```